"Appropriate Legal Notices" is a term in the GNU General Public License version 3. An interactive user interface displays them to the extent that it includes a convenient and prominently visible feature doing two things. The feature displays an appropriate copyright notice. It also tells the user that there is no warranty for the work (except to the extent that warranties are provided), that licensees may convey the work under the license, and how to view a copy of the license. Where the interface presents a list of commands or options, such as a menu, a prominent item in the list meets the criterion.